Dev supports a furniture retailer's help desk bot, which sends a huge product catalog with each request. He marked the catalog for reuse, sent one test question, saw that nothing had been reused, and assumed his setup was broken.

That result is normal for prompt caching in the Claude API. The first request containing `cache_control` only creates the cache, and later requests read from it. In the Claude Cookbook's multi-turn example (August 14, 2024, `claude-sonnet-4-5`), turn 1 read 0 tokens from the cache and wrote 187,360 tokens to it, so 0.0% of the input prompt was cached.

Dev should check the write count on the first response, then send a second request with the same marked content and check the read count. In the Python SDK, `response` is the result of `client.messages.create`:

```python
print(getattr(response.usage, "cache_creation_input_tokens", "---"))  # cache write
print(getattr(response.usage, "cache_read_input_tokens", "---"))      # cache read
```